An IT administrator at a wealth firm is asked what a new tool actually contains, and whether it still works for the advisor whose planning software has not been linked yet.

For Anthropic's Claude for Financial Advisors plugin, both answers are short. The plugin is a set of skills written as plain instructions in Markdown and JSON, and it holds no client data. Data arrives only when an advisor runs a skill: Claude then pulls what it needs from the connected third-party systems. Each skill uses whichever connectors are live at that moment. When a system isn't connected, the skill falls back to paste or upload, so the advisor without a linked planning tool can paste the text or upload the file and run the same skill.